To save typing, the code for a 3D-print farm's job assistant labels each remote service with its host and port. Labels shaped like `localhost:8080` end up in requests, including in chats that operators have kept open for days.

With the MCP connector (beta, Messages API), that label is the `name` of a Model Context Protocol (MCP) server. On Claude Opus 5.6 and Claude Sonnet 5.6, the API rejects `localhost:8080` with a 400 and the code `mcp_server_name_invalid`, since the colon is unsupported. A short name made of ASCII letters, digits, hyphens and underscores avoids the error:

```json
{
  "type": "url",
  "url": "https://example-server.modelcontextprotocol.io/sse",
  "name": "example-mcp"
}
```

The matching `mcp_toolset` then uses `"mcp_server_name": "example-mcp"`. Open chats need more care, because names in `mcp_tool_use` blocks sent back are checked too. The Claude Opus 5.6 and Claude Sonnet 5.6 migration guides explain renaming a server in a running conversation.